**I set CLAUDE_CODE_SCROLL_SPEED to 15, but /scroll-speed in Claude Code displays 10. Are these two separate settings?**

They control one value, the mouse wheel scroll multiplier in Claude Code's fullscreen rendering, a research preview. The `/scroll-speed` command writes the same value that the `CLAUDE_CODE_SCROLL_SPEED` environment variable sets, and it persists the result to `~/.claude/settings.json`.

The mismatch comes from different limits. The variable accepts up to 20, while the dialog tops out at 10. When the variable holds something higher, such as your 15, the dialog shows 10. Be careful with `Enter` in that case, because saving from the dialog persists 10, not the higher number.